Farid's agent works in a web-based file manager where some actions need a key held down during the click. He wonders whether that takes separate press and release steps. In Anthropic's beta Messages API, the browser tools `left_click` and `right_click` handle it in one call. Each clicks at a viewport coordinate or on an element by reference, given as `target` (a `BetaBrowserClickTarget`), and each accepts an optional `tab_id` and an optional `modifiers` string. `modifiers` is a modifier key chord held for the duration of the action, for example "shift", "ctrl+shift" or "cmd+alt". A shift-click with `left_click` has this input:

```json
{
  "target": { "type": "coordinate", "x": 210, "y": 340 },
  "modifiers": "shift"
}
```

The same input shape applies to `right_click`.